A development process may touch production errors in Sentry, ticket requirements in Jira, team notifications in Slack once work is finished, and a company's internal tools and APIs. Claude can work with all of these when each has its own server, with custom servers covering the internal systems. What makes the combination possible is that Claude Code's built-in Model Context Protocol (MCP) client supports connections to multiple MCP servers, chosen to fit the team's specific workflow.